Priya runs platform engineering at a logistics company, and one team's batch jobs keep using capacity that other teams need. She has been asking that team in chat to slow down. The Claude API has an endpoint for this, Set Workspace Rate Limits, which sets or clears rate-limit overrides for one rate-limit group in a workspace:

```
POST /v1/organizations/workspaces/{workspace_id}/rate_limits/{rate_limit_id}
```

An override is a workspace's own value for a limiter type such as `requests_per_minute`. Priya sends a `limits` array, where an integer `value` sets the override and `null` clears it:

```json
{"limits": [{"type": "requests_per_minute", "value": 200}]}
```

Each call targets a single group in a single workspace, so capping a second group takes a second call. The change takes effect within about an hour.